A video-production assistant on Claude Sonnet 5.5 uses async tools for rendering jobs. While a job is outstanding, the editor types a follow-up, and the backend wants to attach a revised length limit as a system-level instruction in the same call. The developer recalls that this pairing is normally refused.

The general rule in Claude Managed Agents concerns `system.message`, the event that appends system context mid-session. When a session is idle with `stop_reason: requires_action`, that event is accepted only if it trails a tool result event in the same request, and it is rejected alongside a `user.message`. Async tools are the exception: with them, a `system.message` can also follow a `user.message` in the same request.

The backend can therefore make one Python call to `client.beta.sessions.events.send(session.id, events=[...])`, listing the editor's `user.message` first and the `system.message` with the length limit second.